The autocomplete box in a translation bureau's internal tool stopped suggesting language pairs right after the owner let staff type free text for that label on Claude projects. Oddly, one long-retired pair, `EN-LA`, is still rejected when the tool tries to apply it.

This is how project tags behave in the Claude Admin API, a beta feature with the header `ce-project-tags-2026-10-09`. The label is a tag key, and the owner switched it from **Predefined values only** to **Any value**. Such a key holds on to its list of values, but the API no longer returns that list, which leaves the autocomplete with nothing to load. Values that are archived on the list continue to be refused.

The tool should take suggestions from the bureau's own data and handle a refusal even for a free-text key. Restoring `EN-LA` is a task for an organization owner at https://claude.ai/admin-settings/tags.